**Q: Hi! I'm new to ad creative work. A colleague told me the creative brief skill in Automations.app's PPC plugin for Claude only handles search ads. Is that so?**

Your colleague is mistaken. The skill, named `ppc-ad-creative-brief`, works for paid search or for social. It belongs to the PPC & Paid Media Skills - Automations.app plugin in the Claude marketplace, and what it drafts is a differentiated ad creative matrix. The plugin's listing attaches two qualities to that draft: it comes with verifiable claims and with a testable message. So whether your ads are headed for paid search or for a social channel, `ppc-ad-creative-brief` is the Automations.app skill described for drafting the creative matrix.